**The life of one object in a customer-owned Google Cloud bucket**

Follow a single object of Sealed Safety Data through a bucket set up for Enterprise Frontier Safeguards (EFS, in beta), where customer-owned storage holds a workspace's data in the customer's cloud account.

*Before it exists.* A Terraform file, downloaded from the Claude Console, builds its home: the bucket, a key, custom roles and grants to Anthropic's accounts. The file also readies the bucket for Transcripts and Safety Cases. An administrator working in the Console downloads the file, applies it and tests the result. One using the Admin API registers the bucket by API, still downloads the file from the Console, applies it, and activates the bucket by API.

*Its encryption.* The key is an `HSM` Cloud KMS key. For that to work, `constraints/cloudkms.allowedProtectionLevels` has to allow `HSM`, and `constraints/gcp.restrictCmekCryptoKeyProjects` has to allow the project.

*While it's stored.* Project roles reach it. Anyone with Viewer can download the objects in all of the project's buckets. That includes any Transcripts and Safety Case files, which aren't sealed, so whoever downloads them can read them. Editors and Owners can also change or delete objects. Share one project among several Anthropic organizations only if you accept that access.

*Its end.* Once the object is 28 days old, the bucket's own lifecycle rules delete it, and they remove it permanently at least a day later. Two storage policies must fit the setup: `constraints/storage.softDeletePolicySeconds` allows 0, and `constraints/storage.retentionPolicySeconds` doesn't apply to the project.